# What agent builders must change for self-hosted Claude Managed Agents 0.20.0

Operators handle most of an upgrade, but four items belong to the people who define agents and write the code that calls them. A coordinator here is an agent that works with subagents.

## Tool names (upgrades from 0.17.0 or earlier)

Releases after 0.17.0 stopped allowing custom tool names that begin with `ant__`. An agent with a tool called `ant__lookup`, for instance, can't start sessions. Publish a new agent version with the tool renamed, then point coordinators and clients to it. Clients should accept both names until existing sessions end.

## Skill versions (upgrades from 0.17.0 or earlier)

A coordinator and its subagents now have to write a skill's version identically, or sessions don't start. `latest` counts as different from the newest version number. Choose one value and point the coordinator to the updated subagents.

## Request payloads (upgrades from 0.16.0 or earlier)

| Instead of | Send |
| --- | --- |
| A `user.define_outcome` event | The task in a `user.message` |
| A number for a memory store's `access` | `read_only` or `read_write` |

Outcomes became unavailable after 0.16.0, and the event returns a `400` error. An outcome that's still open at upgrade time gets no verdict, so let it finish first. The `access` numbers swapped meanings, which gives a numeric client the other permission with no error.

## Fast mode (upgrades from 0.16.0 or earlier)

Check agents that use fast mode with Claude Opus 4.8, or with any model on Amazon Bedrock, Microsoft Foundry, or a `bedrock-invoke` model gateway. Update them to meet the fast mode requirements. Until then you can't save such an agent or override a session's model with fast mode, and existing agents run at standard speed.